**Quick check on Claude Haiku 4.5: still supported? ID and limits?**

Yes, Claude Haiku 4.5 is Active and is one of the current Claude models. Its alias is `claude-haiku-4-5`, which is the string to prefer in requests, and its full dated ID is `claude-haiku-4-5-20251001`.

The context window is 200K tokens and the maximum output is 64K tokens. No current Claude model has smaller limits: all of the others, Claude Haiku 5.5 included, have a 1M context window and 128K maximum output. If you share one configuration across models, size it separately for Claude Haiku 4.5, since limits chosen for the rest of the lineup exceed what this model offers.